Before starting a new campaign, a marketing coordinator named Priya wants to read what Claude has stored about her, in case it still describes a role that she left last spring. So far she has been guessing from the way Claude answers.

Priya has the updated Settings layout, and it shows a Generate memory from chat history setting, the sign of the legacy memory experience. To see her saved memory, she goes to Settings > Your Claude and selects "Open" or "Manage" next to Claude's memory. One thing won't appear there: the view leaves out Claude Duet's working notes. Removing those notes requires deleting her Claude Duet data. The same place in Settings lets her add specific information as an edit, such as her current job title.